# Rewrite log: taking a streaming tool runner from C# to Go

A command-line assistant built on `claude-opus-5-6` is being rewritten from C# into Go. Both versions use the Claude SDK tool runner (beta), which runs tools and loops over API calls automatically.

**Starting point.** The C# code calls `runner.Streaming()`, a nested async sequence with one inner stream for each API call, and prints text as it arrives:

```csharp
await foreach (var stream in runner.Streaming())
{
    await foreach (var streamEvent in stream)
    {
        if (streamEvent.TryPickContentBlockDelta(out var deltaEvent)
            && deltaEvent.Delta.TryPickText(out var textDelta))
        {
            Console.Write(textDelta.Text);
        }
    }
    Console.WriteLine();
}
```

**Change 1: the decision moves to construction.** Go needs `client.Beta.Messages.NewToolRunnerStreaming`. It is passed a `[]anthropic.BetaTool` and an `anthropic.BetaToolRunnerParams` whose `BetaMessageNewParams` field sets `Model`, `MaxTokens` and `Messages`, exactly the shape `NewToolRunner` takes.

**Change 2: errors appear as loop values.** The nesting survives, still one stream per API call, but each Go `range` also yields `err`, to be checked at both levels.

**Change 3: `TryPick` calls become type switches.**

```go
for events, err := range runner.AllStreaming(ctx) {
	if err != nil {
		log.Fatal(err)
	}
	for event, err := range events {
		if err != nil {
			log.Fatal(err)
		}
		switch eventVariant := event.AsAny().(type) {
		case anthropic.BetaRawContentBlockDeltaEvent:
			switch deltaVariant := eventVariant.Delta.AsAny().(type) {
			case anthropic.BetaTextDelta:
				fmt.Print(deltaVariant.Text)
			}
		case anthropic.BetaRawMessageStopEvent:
			fmt.Println()
		}
	}
}
```

`TryPickContentBlockDelta` corresponds to the `BetaRawContentBlockDeltaEvent` case, and `TryPickText` to the `BetaTextDelta` case under `Delta.AsAny()`. The newline now hangs on `BetaRawMessageStopEvent`. Adding a case for `anthropic.BetaInputJSONDelta` that prints `PartialJSON` would show partial JSON as well.